Eight gigabytes looked like the right answer on the sizing spreadsheet for a construction bid comparison app. Its self-hosted Claude Managed Agents server often has close to 128 agents reading contractor proposals together, all started by one script that an agent wrote. Then a teammate pointed out that the app also uses the Files API.

That detail changes the memory line. The fan-out is a dynamic workflow (in beta), where an agent's script starts many agents and combines their results. For runs that often approach 128 simultaneous workflow agents, the maximum under the default `scheduler.max_concurrent_turns`, each server should have 4 vCPUs and 8 GiB of memory. Using the Files API calls for 1 GiB more, so the spreadsheet should read 9 GiB per server. The CPU figure stays at 4 vCPUs either way.